**My plugin passed `claude plugin validate`. Does that mean the directory will accept it?**

*I got the green check in Claude Code, so I assume my README, license, and name are all fine for Anthropic's directory.*

That assumption is mistaken. The `claude plugin validate` command looks only for syntax and schema errors. A `✔ Validation passed` result tells you that the manifest and component files parse, and it says nothing about the directory's own requirements.

Those checks, such as the README, license, and name checks, don't run in the command. To run them, use the **Validate** button in the developer portal at claude.ai/directory/manage, which runs every validation check. A plugin with neither a `LICENSE` file nor a `license` field in `plugin.json`, for instance, is blocked by validation there.